A utilization manager at a Medicare Advantage plan wants the letters that go out after a coverage decision to look like her organization's own correspondence. Her team uses the Prior Authorization Review skill, a Claude Code skill in the anthropics/healthcare GitHub repository built for health insurance payer organizations.

The skill supports custom templates for prior authorization notification letters. During Subskill 2, the step named Decision & Notification, it automatically searches its notification letter templates folder. When it finds a template that matches the decision type, it uses that template to generate the letter. She therefore writes her plan's letter as a template file and saves it in that folder under a name the skill recognizes. The skill's recommendations are drafts, and a professional must review and confirm them before they become final decisions.